Two colleagues on a design campaign each have a favourite binder, and their manager fears that the passing criteria will be bent once results arrive. Check A4 of Anthropic's binder-gauntlet skill tells Claude to state a consensus rule before looking at the results and to apply it uniformly to every design.

The skill's example rule reads: "every independent predictor you ran — at least one, held back from selection — reproduces the designed pose at DockQ ≥ 0.49 and its interface confidence is in the range of the positive controls". DockQ scores agreement with the designed pose, and positive controls are known binders or natural partners of the target.

A caveat comes with the rule: once it is used for selection, it is no longer an independent check. The skill therefore says to state the rule before the first round and hold at least one predictor or protocol back for the final pass.